Replacing old messages with an API-written summary, then sending back the thinking blocks from turns you kept, is not yet part of the standard Claude API. It is a beta limited to select models, such as Claude Fable 5.1, so the request has to opt in with a header. The Python SDK takes it in `betas`. Here `summary` is the earlier compaction response and `kept_turns` holds the unchanged messages that followed the summarized ones:

```python
reply = client.beta.messages.create(
    model="claude-fable-5-1",
    max_tokens=8192,
    betas=["compact-2026-09-04"],
    thinking={"type": "adaptive"},
    messages=[
        {"role": "assistant", "content": summary.content},
        *kept_turns,
        {"role": "user", "content": "Which day should the release go out?"},
    ],
)
```

That value, `compact-2026-09-04`, is the required header for compaction and preserved thinking.